A solo attorney advising small businesses has no budget for a commercial tracking service and assumes that automated monitoring of agencies is out of reach.

The regulatory-legal plugin in Anthropic's claude-for-legal GitHub repository does not require one. Part 4 of its `/regulatory-legal:cold-start-interview` skill, which covers feed sources in 2-3 minutes, treats free feeds as the baseline, so every team gets monitoring regardless of subscriptions. After mapping free feeds to the regulators on his watchlist, Claude asks whether he has a paid regulatory feed subscription (which provider, which alerts are configured) and whether he uses CourtListener (which trackers). These are additive, not required. A yes means they are configured as an enrichment layer on top of the free feeds. He answers no to both, and the free feeds are sufficient to proceed.